A developer building a writing coach has two questions: how can some sessions consult an author's style notes without changing them, and how does each author get separate notes? Both are settled when a session is created in the docker-memory demo of Anthropic's claude-quickstarts repository.

Attaching the memory store with `access: read_only` lets a session read but never write, because the file tools refuse writes under that mount:

```sh
--resource "{type: memory_store, memory_store_id: $store, access: read_only}"
```

For separation, he passes a different `memory_store_id`. That store is a blank slate, and sessions of the first store never see it. The demo's README gives the pattern as one store per end user, so each author in his app would have a store of their own.